`MessageBatch.ProcessingStatus` is a class in the Anthropic Java SDK, not a Java enum. It is the type returned by `processingStatus()` on a `MessageBatch`, the object that represents a Claude Message Batches API batch. Because of that, a status value such as `ENDED` is compared by calling `equals`.

```java
boolean ended = batch.processingStatus().equals(MessageBatch.ProcessingStatus.ENDED);
```